Protection on a claude.ai project can outlast the setting that led to it. Say someone creates a private project in the new projects experience on a trusted device, and it begins protected, meaning usable only on registered trusted devices. The organization then switches the setting off, yet the project remains protected and the beta project tag endpoints return `404` for its tags. The setting in question is **Require trusted devices**, under **Remote sessions** on the Capabilities page of **Organization settings**.